**Letting the Claude API retry a refusal for you**

A developer may want a refused request to be tried on a different model without writing the second call, and to receive a single response at the end. The Claude API can do that retry itself. The feature is called server-side fallback, it is in beta, and it is controlled by the `fallbacks` request parameter. Enable it by sending `server-side-fallback-2026-07-01` as the beta header. If no accepted beta accompanies the field, the result is a 400 error:

```text
fallbacks: Extra inputs are not permitted
```